OilPriceAPI is an energy commodity MCP server that is available as a plugin in the Claude marketplace on claude.com. According to its listing, it provides live spot prices for 70+ commodities. The listing names five of the products it prices: Brent, WTI, natural gas, diesel and gasoline.